Notifications from Zoom are reaching a data analyst's server, but he can't tell where in each message to find the meeting's title or identifier. The Express handler example in the partner-built Zoom plugin, part of Anthropic's knowledge-work-plugins repository, shows the layout. A webhook body carries `event`, the event type, and `payload`, with the details under `payload.object`.

```javascript
const { event, payload } = req.body;

switch (event) {
  case 'meeting.started':
    console.log(`Meeting started: ${payload.object.topic}`);
    break;
  case 'meeting.ended':
    console.log(`Meeting ended: ${payload.object.uuid}`);
    break;
  case 'recording.completed':
    processRecording(payload.object);
    break;
}
```

For `meeting.started` the example reads `payload.object.topic`, and for `meeting.ended` it reads `payload.object.uuid`. When `recording.completed` arrives, it hands the whole `payload.object` to `processRecording`, a recording processor that the example calls without defining.